**Which Jobber records have create and update tools**

Clients, properties, and requests are the three kinds of record for which both a create tool and an update tool appear. For clients the pair is `create_client` and `update_client`. Properties have `create_property` and `update_property`, and requests have `create_request` and `update_request`. The six names come from the tool list on the Claude marketplace page of the Jobber plugin, which supplies Claude with business context from a user's Jobber account.